**`excludedCommands` as an alternative to `sandbox.allowAppleEvents`**

`excludedCommands`, the Claude Code setting that lists commands to run outside the sandbox, offers an alternative to `sandbox.allowAppleEvents` on macOS. The latter key lets sandboxed commands send Apple Events, which tools such as `open` and `osascript` need. To run just one such tool outside the sandbox, add a pattern such as `open *` to `excludedCommands`. This carries its own risk: an excluded `open` command can launch any file or app, including one that Claude wrote.